# Claude Code FAQ: where things run and where they are configured

**Is a session in the Desktop app local or cloud?**
That depends on the selection. With **Cloud** selected, you start a cloud session. With **Local** selected, you get a local session, as you do in a terminal or an IDE.

**Why does a cloud session keep going when my laptop is shut?**
It isn't running on your machine. It runs on cloud infrastructure, which is Anthropic-managed by default or a self-hosted environment operated by your organization.

**Can I start a cloud session without the Desktop app?**
Yes. `claude --cloud`, claude.ai/code, the Claude mobile app, and a cloud scheduled task all start one.

**I started a session in my IDE. How do I get to it from another device?**
An IDE session is local, and Remote Control is the feature for reaching a local session from another device.

**`/mcp` lists a server I never configured in Claude Code. Where did it come from?**
It may be a connector, meaning an MCP server added to your claude.ai account. Connectors appear in `/mcp` beside your locally added servers when you sign in to Claude Code with that account. Your organization can provision connectors too, and it can set per-tool controls on them.

**Where does the JavaScript from Code Mode run?**
Claude Code runs it in your session. Code Mode is an experimental feature in which Claude writes JavaScript that makes several tool calls, so that they happen in one step.